Acting on one Claude Managed Agents (beta) environment from Go needs three arguments, while enumerating environments needs two. The extra argument is the environment ID, placed between the context and the params struct. Retrieval is `client.Beta.Environments.Get` with `anthropic.BetaEnvironmentGetParams{}`. Making it read-only is `Archive` with `anthropic.BetaEnvironmentArchiveParams{}`. Removal, allowed only when no sessions reference the environment, is `Delete` with `anthropic.BetaEnvironmentDeleteParams{}`. All three structs may be passed empty in the Anthropic Go SDK. The two-argument call is `client.Beta.Environments.List`:

```go
environments, err := client.Beta.Environments.List(ctx, anthropic.BetaEnvironmentListParams{})
if err != nil {
    panic(err)
}
```